# Getting back thinking from before yesterday's edit

Yesterday your code rewrote the `system` prompt of a running `claude-sonnet-5-5` conversation, invalidating the earlier thinking blocks, and newer blocks have been produced since. Put the original prompt back and the Claude API accepts the earlier blocks again. The newer ones fail from that point, so they must come out of the history, or `thinking.block_binding.prefix_mismatch_behavior` has to remain `"drop_block"` (beta header `thinking-binding-controls-2026-08-01`). Undoing the change this way is an option for recent changes behind preserved thinking's "bound to a different conversation" error.